Before reassigning a laptop, a technician notices that the old Cowork tasks are gone but the Claude Desktop data folder still holds other content. She expected the automatic cleanup to have emptied it.

With the HIPAA configuration applied, Claude Desktop automatically deletes inactive task folders for Cowork (local mode), the Cowork sessions that run on the computer itself. Two other things in the Claude Desktop data folder are not deleted automatically:

- Everything else in `local-agent-mode-sessions`, which is data Cowork keeps between tasks, such as memory and plugins
- `vm_bundles`, which holds the disk images of the virtual machine that runs shell commands

Task folders for background sessions that Dispatch created also stay until they are deleted. Securing and deleting this remaining data is the organization's responsibility, so the technician has to handle those locations herself.